First-party product reports about keeping the prompt cache describe those product surfaces and do not carry over to Claude API customers. The serving path is different, so behavior observed on a first-party surface may not match what an API app experiences. Before an API customer relies on any such claim, it should be checked with an API-side probe.